**Handoff note: taking over the pricing-assistant eval**

You are inheriting the eval for our pricing assistant, which runs on the Claude API. It is a set of customer questions, each with a gold answer (the expected response) and a grader that marks pass or fail. Four habits will keep its numbers honest.

First, find out when the gold answers were last verified. Many of them quote prices, and prices change. The same applies to any case that depends on a date, an API response or a library version. If the key is out of date, a response that is right today gets marked wrong.

Second, leave individual generated cases alone. A script builds most of the set from the product catalog. When you spot a malformed question, treat it as a symptom of something upstream. Editing that one row leaves its siblings, produced by the same bug, sitting in the set. Change the script and regenerate.

Third, suspect the eval before the model when results look strange. If every variant scores around 0%, a broken case or grader is a more common cause than a task nobody can do. Likewise, if our clearly weaker prompt beats the clearly stronger one on some item, a bug is far more likely than a real reversal.

Fourth, open every results summary with the known gaps between the eval and production. Ours has one obvious gap: each case is a single question, while customers hold long conversations. People reading the scores need that sentence at the top so they can judge how far the results transfer to the live assistant.